A software engineer on a mapping team has been asked to extend the tool that her colleagues use for reviewing aerial images. She needs a starting structure for the extension, an interface for it and code that follows the platform's conventions. Connection problems have slowed her down too.

Her team's tool is FiftyOne, the open-source platform by Voxel51, and the FiftyOne plugin in the Claude plugin marketplace has development skills for this job. They help scaffold custom FiftyOne plugins with operators and panels, build UIs with the VOODO design system, generate Jupyter notebooks and enforce FiftyOne code style conventions. They also help troubleshoot common issues such as persistence, connections and performance, which includes the kind of problem she has met. She can start with the example prompt "Scaffold a new FiftyOne plugin" and ask for the rest in natural language.